**Calendar events in Claude for Android: fixing events that don't open correctly**

Calendar events are one of the things Claude for Android can create or draft through the phone's calendar app. If those events aren't opening correctly, three checks on the calendar app apply. Verify that a calendar app is installed. Check that the preferred calendar app is set as the default for calendar events. Make sure the calendar app being used is up to date.